Four private ranges are blocked with no configuration when you install the `cma-sandboxes` Helm chart of self-hosted Claude Managed Agents: `10.0.0.0/8`, `172.16.0.0/12`, `192.168.0.0/16` and `100.64.0.0/10`. Cluster addresses elsewhere need your attention if sandboxes run with `egress.mode: publicInternet`. The usual case is the Kubernetes API endpoint, which tends to be public, such as `203.0.113.10/32`. A pod, service or node range outside those four is the other case. On GKE, this command prints the endpoint:

```bash
gcloud container clusters describe my-cluster --format 'value(endpoint)'
```

Add each such address or range to `egress.clusterCIDRs` in `cma-values.yaml`.